A computer science student building a Zoom chat project for class has two similar-looking web addresses in his notes and can't remember which one belongs to the permission step of sign-in and which one hands back the token.

The team-chat skill of the partner-built Zoom plugin, in Anthropic's knowledge-work-plugins GitHub repository, flags this OAuth URL split as easy to mix up. The two addresses are:

```
authorize step:               https://zoom.us/oauth/authorize
token step (all grant types): https://zoom.us/oauth/token
```

The authorize step uses the first URL. The token step uses the second URL for all grant types, a grant type being the method by which an app obtains its token. So the token address stays the same whether he uses User OAuth (authorization code) for the Team Chat API or client credentials for the Chatbot API.